To put a question to an investigation log in Anthropic's claude-for-legal `employment-legal` plugin, a user supplies two things in order: the matter name, then the question. That order comes from the skill's front matter, which declares its argument hint:

```
argument-hint: "[matter name] [question]"
```

The skill that carries this hint is `investigation-query`, and the user calls it by typing `/employment-legal:investigation-query` ahead of those two arguments.